**The extension contract (MCP roadmap deliverable)**

The extension contract is a planned deliverable of the SDK Working Group, together with the Core Maintainers, in the Model Context Protocol (MCP) roadmap last updated 2026-11-16. It would cover which role an extension binds (host, client, server, agent) and what each does when the capability is declared. It would also cover what SDKs must support natively and how extensions are packaged. Capability additions would be handled as versioned changes to the extension, and auth would be treated as its own area. Delivery may differ from this description or be deferred.